**How to set up Claude-issued auto-connect for a plugin**

Claude's plugin auto-connect is a beta, announced on November 3, 2026, for admins on eligible Team and Enterprise plans. The admin sets a plugin up once, and members with a matching email are then connected automatically when they log in to Claude. No identity provider is needed. The connector's provider must support auto-connect, so confirm that first.

1. Go to Organization settings > Connectors and open the connector.
2. Next to Managed authorization, choose Set up.
3. Pick Claude-issued.
4. Ask someone who runs the connected app to add your organization's issuer URL as a trusted issuer.

The first three steps happen in Claude, while the fourth happens on the connected app's side and needs a person who operates that app.

**When a member leaves the organization**

Departure is handled only partly by Claude. Once someone leaves, Claude stops signing that person in to the connected service. Access that the service already granted does not end at that moment; it stays valid until it expires. Anthropic therefore advises admins to remove the person from the connected service as well, and to do so before the email address is reused.